**`platform_memory_updated` in the Claude Compliance API**

`platform_memory_updated` is an activity type returned by the Claude Compliance API activity feed, `GET /v1/compliance/activities`. It records that an agent memory document had its content or its path updated. Two identifiers are required on the record: `memory_id` for the memory and `memory_store_id` for the memory store that holds it. The fields `memory_version_id` and `workspace_id` are optional and may be null. An excerpt looks like this:

```json
{
  "type": "platform_memory_updated",
  "memory_id": "mem_01HX...",
  "memory_store_id": "memstore_01HX..."
}
```